Asking a Claude Managed Agent a question in Python follows a set order: open the session's event stream, send the question from inside the open stream's `with` block, and loop over the events that arrive. The question travels as an event of type `user.message` carrying text content. The two Anthropic SDK beta methods involved are `client.beta.sessions.events.stream` for receiving and `client.beta.sessions.events.send` for sending.

```python
with client.beta.sessions.events.stream(session.id) as stream:
    client.beta.sessions.events.send(
        session_id=session.id,
        events=[{"type": "user.message", "content": [{"type": "text", "text": "How many notes are there?"}]}],
    )
    for ev in stream:
        print(ev.type)
        if ev.type == "session.status_idle" and ev.stop_reason and ev.stop_reason.type == "end_turn":
            break
```